**Once cross-matter reading is turned on globally in the product-legal plugin, there's no place to say that one particular matter should be treated differently. Is that so?**

There is such a place. The `matter.md` template in the matter-workspace skill of Anthropic's claude-for-legal product-legal plugin ends with "Notes on confidentiality". Each matter has a confidentiality level of standard, heightened or clean-team. For a heightened or clean-team matter, those notes record three things: why the matter has that level, who may see the matter files, and whether cross-matter context is permissible even if it is globally on. The global setting is the `Cross-matter context:` flag in the practice-level CLAUDE.md, which governs whether skills may read across matter folders.